In a genomics lab, one staff scientist runs long analyses all week while most of her colleagues ask only occasional questions. The lab head wants more capacity for her and needs a price.

The Claude Team plan for scientists, Anthropic's discounted plan for academic and nonprofit research groups, offers a Premium seat for this. It costs $15 per month under promotional pricing, and its regular price is $100 per month. Premium includes everything in the Standard seat, such as Claude Science, Claude Code, Cowork and shared projects. It adds 5x more usage and higher limits for long-running analyses. Extra usage limits still apply to that 5x figure, so the seat is not unlimited. The $15 price excludes applicable tax, is not guaranteed given limited availability, and is confirmed after verification at sign-up.